**Q: We're pinned to an older Anthropic SDK. Our tool runner sometimes returns a half-finished answer on code execution tasks and throws no exception. What's going on?**

Check `stop_reason` on that final message, because it may be `"pause_turn"`. The Claude API returns this value when the sampling loop for server-side tools, such as code execution, reaches its iteration limit. In releases before `anthropic` 1.1.0 (Python) and `@anthropic-ai/sdk` 0.121.0 (TypeScript), the tool runner (beta) ends on a paused turn and returns it as the final message with no error. On those releases, handle the pause in a manual loop: append the response unchanged as an assistant message, send the request again, and cap the resumes. From those versions onward, the runner resumes by itself.